**With auto-fix on in Claude Code, what actually happens when a check fails? Does Claude push to my PR or just leave suggestions?**

It can push. While auto-fix is active on a pull request, Claude receives GitHub events for that PR, including new review comments and CI check failures, and investigates each event before deciding how to proceed. When Claude is confident in a fix and the fix doesn't conflict with earlier instructions, it makes the change, pushes it, and explains in the session what was done. Other events are handled differently: an ambiguous or architecturally significant review comment leads Claude to ask you first. Auto-fix requires the Claude GitHub App on the repository.